With an export query already typed, a developer at a campground booking site is about to pull last summer's real chats with the Claude-powered reservation assistant. The plan is to save them as test cases, commit the file, and tidy up afterward if anyone objects.

The order needs reversing. Production traffic can supply the inputs for an eval of a Claude app, which is a set of examples run through the app and graded. The `/claude-api build-eval` workflow makes two kinds of question mandatory in that case: retention questions and questions about PII (personally identifiable information). They are asked before the data is pulled, not after the input file is committed.

So the developer leaves the query unrun, raises both questions with the person who owns the eval, and exports the chats only afterward.